**Zoom Meeting SDK JWT: format**

A Zoom Meeting SDK JWT, the JSON Web Token used to authenticate a Windows app, has three visible traits according to the Zoom plugin's Windows authentication guide. Its length is 200-500 characters. It starts with `eyJ`. It contains two periods (`.`), which divide it into three parts. The guide's shortened example of such a token is `eyJhbGciOiJIUzI1NiIsInR5cCI6IkpXVCJ9.eyJhcHBLZXk...`.